Priya runs the authorization server for her company's MCP (Model Context Protocol) server. Outside developers keep emailing to ask whether their clients can identify themselves with a hosted URL instead of signing up first. She has already built support for that and wants clients to discover it without asking.

The mechanism she built is Client ID Metadata Documents (CIMD), in which a client's `client_id` is an HTTPS URL pointing to a JSON document with the client's metadata. Under the MCP specification, version `2026-07-28`, an authorization server announces CIMD support by including one property in its OAuth Authorization Server metadata:

```json
{
  "client_id_metadata_document_supported": true
}
```

MCP clients SHOULD check for this capability, so once Priya publishes the property, clients can learn from her metadata that URL-based client IDs work with her server.